# Handoff note: CA inventory across a mixed MCP tunnel deployment

After a token leak on a Claude Enterprise MCP tunnel, the engineer gives the Owner a list of the certificate authorities (CAs) that belong on the tunnel. This sample note covers a tunnel with several kinds of install.

**To:** Owner. **From:** tunnel stack engineer.

| Install | How I printed the CA fingerprint | Result |
|---|---|---|
| `mcp-tunnel` (Helm, cluster A) | Default name, cluster A context | Fingerprint listed |
| `tunnel-staging` (Helm, cluster A) | Its own name in place of `mcp-tunnel`, cluster A context | Fingerprint listed |
| Argo CD install (cluster B) | Helm instructions, cluster B context | Fingerprint listed |
| Docker Compose host 1 (stopped) | From its deployment directory | Printed nothing |
| Docker Compose host 2 (added to host 1's install) | Same CA as host 1 | See host 1 |

Reasons for these choices:

- Every install of the tunnel counts. Being stopped doesn't exclude host 1, and sharing cluster A doesn't merge the two Helm installs into one row.
- A host added to an install uses its first host's CA.
- Helm commands assume `values.yaml` and the name `mcp-tunnel`, so the renamed install needed its own name in every step and command, linked pages included.
- Argo CD and `kubectl apply` installs, Kustomize among them, follow the Helm instructions wherever their tool has none of its own.

Host 1 has connected to this tunnel before and printed nothing, so I added its old fingerprint from our records. Please tell me if any printed fingerprint is missing under **Certificates**. For an install that has ever connected, that also means adding its old fingerprint from our records.